A score of 100 marks a review finding as absolutely certain and definitely real, while 0 marks it as a false positive with no confidence behind it. Between those ends, 75 means highly confident that the issue is real and important, 50 means moderately confident that it is real but minor, and 25 means somewhat confident that it might be real. Anthropic's Code Review Plugin uses this 0-100 confidence scale to rate each pull request issue.